Dmitri, a senior engineer, has been asked to work with a colleague from the commercial side who now builds prototypes without a programming background. He is unsure how the two of them should divide the work.

One division appears in the words of Jared Sires, a former account executive who became a go-to-market product manager at Anthropic after building sales tools with Claude Code. In Anthropic's June 5, 2026 article, he said that with the technical barrier dissolving, he was "almost able to design more products and have senior engineers help me implement to the final stretch." He added that he was able to "augment and do more things."

In Sires's description, hedged with his own "almost," he takes on more of the product design, and senior engineers help with implementation to the final stretch.